**Sorting a company's Claude tools into the right category**

An IT administrator at an architecture firm keeps a spreadsheet of software, with a link to each vendor's help articles. The firm uses two Anthropic offerings: staff work in Claude for Work, and a developer calls the Anthropic API from an internal estimating tool. On Anthropic's Privacy Center, the administrator sees articles marked for different product groups and is unsure which group the two rows belong to.

Both belong to the same one. Anthropic's Privacy Center classifies Claude for Work and the Anthropic API as commercial products. The other group, consumer products, includes Claude Free, Pro and Max, along with Claude Code when accounts from those plans use it. The administrator should label both rows "commercial" and link to articles that say they are about commercial products, such as "Can you delete data that I sent via API?"